**Knowing an `id` before it can be used**

A streaming client learns the response `id` at the very start of a reply, which makes it tempting to queue the next turn right away. On a message thread, the beta feature of the Claude API that keeps the conversation on the server, doing so risks a 404 error: the earlier response is still being generated. Record the `id` when the `message_start` event delivers it and keep reading the stream. The signal that permits sending that `id` as `previous_message_id` in a continue request is `message_stop`.